**I archived a vault credential on our self-hosted Claude Managed Agents server and the request succeeded. The secret is gone from our secret manager now, as it would be on the hosted service?**

A successful response doesn't prove that. On hosted Claude Managed Agents, archiving a vault or credential purges its secrets. A self-hosted server that stores secrets in your own secret manager behaves differently: if the deletion in the secret manager fails, the archive or delete request succeeds anyway and the secret stays behind.

To catch this, look in your server's log for a failed removal that carries the credential's ID. When you find one, delete that secret from the secret manager yourself.